Sofia's agent ends each review with a paragraph of prose, and her script hunts through it for words like "approve" or "deny" before updating the database. The parsing breaks whenever the phrasing changes.

A custom tool with a schema replaces that script. In the Claude Cookbook's fraud review agent on Claude Managed Agents, the verdict is saved by calling `record_decision`. Three inputs are required: `transaction_id`, `decision` and `reasoning`. The `decision` field is an enum limited to `approve` or `reject`. The remaining four are optional:

```python
"confidence": {"type": "number"},
"risk_factors": {"type": "array", "items": {"type": "string"}},
"escalated": {"type": "boolean"},
"recommended_decision": {"type": "string", "enum": ["approve", "reject"]},
```

The host-side Python handler writes the decision to MongoDB Atlas and confirms it by returning `{"recorded": True, "decision_id": ...}`, so Sofia receives structured fields and the agent receives the ID of the stored decision.